Whether a company gets incremental gains or compounding advantages from AI agents depends on how it frames the work, by one services firm's argument. Framing it as a matter of implementing technology leads to the smaller result. Seeing it as an imperative to reinvent the business leads to advantages that compound until they are impossible to replicate. Accenture put forward this distinction in its outlook for the 2026 State of AI Agents report, published by Anthropic.